**Reference card: where each value goes in a Claude API request (TypeScript SDK)**

Developers adding to a working call often put the right value in the wrong slot. The baseline below has only `model`, `max_tokens` and `messages`:

```typescript
const response = await client.messages.create({
  model: "claude-opus-5-6",
  max_tokens: 16000,
  messages: [{ role: "user", content: "What is the capital of France?" }],
});
```

| Value | Location | Condition |
|---|---|---|
| Workspace id (`wrkspc_...`) | `anthropic-workspace-id` header in the client's `defaultHeaders` | The API key is not scoped to one workspace |
| User profile id | `user_profile_id` on `client.messages.create` | Non-beta feature |
| Operator instruction that arrives mid-conversation | `role: "system"` entry in `messages` | Supporting models only, with no beta header |

The workspace id is a client setting, written as `new Anthropic({ defaultHeaders: { "anthropic-workspace-id": "wrkspc_..." } })`.

A profile id is returned by the `client.userProfiles` namespace, which offers `create(...)`, `retrieve(id)` and `list()`.

The late instruction, called a mid-conversation system message, travels through the ordinary `client.messages.create`. The stable top-level `system` block stays unchanged and keeps its cache marker:

```typescript
const response = await client.messages.create({
  model: MODEL_ID, // must support mid-conversation system messages
  max_tokens: 16000,
  system: [
    { type: "text", text: STABLE_SYSTEM, cache_control: { type: "ephemeral" } },
  ],
  messages: [
    ...history,
    { role: "user", content: userMessage },
    { role: "system", content: "Terse mode enabled - keep responses under 40 words." },
  ],
});
```

Unsupported models reject that entry with a 400 (`role 'system' is not supported on this model`). It cannot open the array. It must follow a user message or an `assistant` message ending in server-tool use, and it must be last or be followed by an `assistant` turn.